**Interview round: on-demand compaction for an agent engineer**

These questions test knowledge of on-demand compaction, a Claude API beta (header `compact-2026-09-04`) that returns a summary of a conversation when the application asks. A strong answer follows each one.

*How do you ask for the summary?*
Send the conversation in its present form and add `"compaction": {"type": "summarize"}`. The API makes one summarizing pass over all the messages in that request.

*Your agent has a tool that issues refunds. Is it risky to include it?*
Including it is correct. The compaction request should carry the same system prompt and tools as the other requests in the conversation. During summarization the definitions are read, but no tool is ever run.

*Where do the summarizer's settings come from?*
They come from the request itself. Whatever model, system prompt, tools and thinking settings the compaction request names are the ones the summarization call works with.

*The agent still runs on a 4.x model. Can it use the feature?*
Yes, if the model is claude-sonnet-4-6, claude-opus-4-6, claude-opus-4-7 or claude-opus-4-8. Those are the supported models of that generation.

*Your client builds text by concatenating streamed deltas. What will it collect?*
Nothing, because a streamed compaction emits no `content_block_delta` events. The entire block rides in one `content_block_start` event, which `content_block_stop` then closes. The client should also tolerate `ping` events ahead of that pair or in the middle of it.